The engineering director at a payments startup wants to know how much each developer's Claude Code use cost last month. Her current method is dividing the total by headcount in a spreadsheet.

The cost endpoint of the Usage and Cost Analytics API (beta) breaks this down directly. Filter on the product and group by `actor`, the identity that made each request:

```
GET /v1/organizations/analytics/cost
    products[]=claude_code&group_by[]=actor
```

The request also takes the `starting_at` and `ending_at` dates, spanning at most 31 days, and needs the headers `anthropic-version` and `anthropic-beta: analytics-usage-cost-2026-08-24`. Each row holds the identity in `group` and the amount in `cost`.

If the startup is a Claude Console organization, it has a second option. The Claude Code Analytics API reports per-user Claude Code activity along with estimated cost.